Token estimates come out too low when a request carries several Claude tools and only one of them is counted. The additional token usage of all included tools belongs in the calculation. A second check for multi-tool requests is that the version of a tool fits the model named in the call. Both rules apply when file editing is paired with something else on the Claude API, for example the bash tool for running shell commands. The file-editing half of such a pairing is the text editor tool, which can be used together with other Claude tools.